**A careful name is not a lock**

A print shop's developer runs self-hosted Claude Managed Agents with one environment for proofing artwork and another, named "press-operators-only", whose workers can reach the shared drive that feeds the presses. Workers are the programs that run the agent's shell and file tools. He assumes designers can't use the second environment.

They can. Environments in one deployment don't keep trust levels apart. Every caller with a role can run sessions in every environment, with whatever network and files that environment's workers can reach, and the server API key reaches all environments as well. A designer with a role could start a session that touches the press drive.

Each deployment serves one tenant at one trust level. The press work belongs in its own deployment, with its own database, server API key, and workers.